A scrolling sign in a climbing gym should display the route descriptions that an agent writes. The Java program driving it receives tool calls and status changes as well, and it needs only the words.

On a Claude Managed Agents stream, the agent's output arrives in events where `event.isAgentMessage()` is true:

```java
try (var stream = client.beta().sessions().events().streamStreaming(session.id())) {
    for (var event : stream) {
        if (event.isAgentMessage()) {
            event.asAgentMessage().content().forEach(block -> block.text().ifPresent(textBlock -> System.out.print(textBlock.text())));
        }
    }
}
```

`event.asAgentMessage().content()` holds the message's blocks. `block.text()` is an optional text block, hence `ifPresent`, and that text block's own `.text()` returns the string to print. A full loop adds branches for paused tool calls and idle status. Direct iteration over the stream needs version 3.3.0+ of the Java SDK.